One-word ticket labels can come back from Claude without a reasoning step when a Python script sends the thinking-off value that matches its model. The script below targets Claude Sonnet 5.5 through the Messages API, then walks `response.content` and prints `block.text` for blocks of type `"text"`. Claude Haiku 5.5 needs a different pair of arguments: `model="claude-haiku-5-5"` with `thinking={"type": "disabled"}`.

```python
client = anthropic.Anthropic()

prompt = (
    "Classify this support ticket as billing, bug, or feature "
    "request. Reply with the label only: Please add a dark mode."
)

response = client.messages.create(
    model="claude-sonnet-5-5",
    max_tokens=1024,
    thinking={"type": "between_tools"},
    messages=[{"role": "user", "content": prompt}],
)

for block in response.content:
    if block.type == "text":
        print(block.text)
```